A chief investment officer has five minutes before a meeting and asks an associate what the volatility write-up will contain and where the conclusion sits.

The associate is running `/analyze-option-vol`, a command in the LSEG Financial Analytics Plugin in Anthropic's anthropics/financial-services repository. Its report puts the conclusion first: it leads with the key vol finding, whether implied volatility is rich or cheap versus realized volatility. The surface summary, option pricing and detailed comparison follow in that order.

Five elements are presented in all:

- a vol surface summary table
- a Greeks table, covering the option's price sensitivities
- an implied vs realized comparison
- a vol regime assessment
- strategy recommendations

With little time, the officer can read the opening finding alone, while the tables and the detailed comparison further down hold the figures behind it.